A library that did not exist when a Claude model was trained is absent from that model's weights, the fixed numbers that hold its knowledge. A Claude Code user can supply the library's documentation in context, and Claude will use it for that request. The weights gain nothing from this, and the underlying model keeps none of the information afterward. Lydia Hallie, in her claude.com article of July 7, 2026, sums up this effect of prompts and context as "steering, not teaching."